**Review checklist for a printable lesson page**

A finished page on a lesson's Design canvas can be checked against the instructions that Claude receives in `rendering/claude-artifact.md`, a file of the `k12-lesson-plan-creation` skill in Anthropic's anthropics/k12-teacher-skills repository. The items below cover the design system, the use of page height and the math figures.

**Design system**
- If a design system is marked as the default, the page uses it.
- If the teacher named a design system, the page uses that one.
- If neither applies, Claude has not asked the teacher about one.

**Page height**
- The height was planned before the page was written, with element heights budgeted.
- Nothing is rendered past the page's limits, where content would be cut off.
- The page is filled before the next one starts.
- A new page begins for one of two reasons: the next task or section will not fit, or `lesson.json`, the lesson's content file, starts one there.
- A writing space or grid that comes last on the page reaches the bottom margin.
- The spare height has gone to the space someone writes in and never to a header.

**Math figures**
- Each figure is black on white, so it survives photocopying.
- Grid cells are square and measure at least a quarter inch. A grid running from −8 to 8 takes about 4 inches.
- A number line that students will mark spans most of the page's width.
- A figure that students plot or mark on has been drawn blank.